**Where does CLAUDE.md go, and what do I set so a Python Claude Agent SDK agent sees it?**

Put CLAUDE.md, the agent's persistent memory and instructions file, in the agent's working directory, then aim `cwd` at that directory. The Claude Cookbook tutorial "The chief of staff agent" (September 12, 2025) stores it at `chief_of_staff_agent/CLAUDE.md` and configures the agent this way:

```python
from claude_agent_sdk import ClaudeAgentOptions

options = ClaudeAgentOptions(
    model="claude-opus-5-5",
    cwd="chief_of_staff_agent",
    setting_sources=["project"],
)
```

Notice that `cwd` names the folder containing the file rather than the file itself. The tutorial passes `setting_sources=["project"]` alongside `cwd`, and the options go to `ClaudeSDKClient` through its `options` argument.